The "Your own CA" and "Your own server certificate" certificate options for an MCP tunnel in Claude Enterprise set different rules for the key of the certificate authority (CA). Under "Your own CA", the key must be ECDSA only, with no passphrase. Under "Your own server certificate", the CA key can be ECDSA or RSA, and an RSA key must be 2,048 bits or larger.